A general counsel reads drafts as plain text, her litigation support analyst prefers data files, and outside counsel works in spreadsheets. She asks what files she will receive from an element mapping and whether there is a quick overview.

The `/claim-chart` skill in Anthropic's litigation-legal plugin (repository anthropics/claude-for-legal) writes the chart in several forms: markdown, CSV (the values plus a `_sources` companion file), and Excel or Sheets according to the user's preference. The work-product header, which the skill loads from the user's configuration, goes on every output.

The run ends with a summary readout that covers:

- claim(s) and target(s)
- jurisdiction and phase
- element counts by state
- the gap list
- file paths
- a reminder that every cell is a lead

The reminder reflects the skill's position that an attorney must verify each mapping.